The infrastructure lead for a hotel booking engine keeps a spreadsheet of vendor components and the oldest version that each vendor still backs. One row is empty: the software that connects the team's internal tools to Claude. He also worries that the floor could rise one day without warning.

For MCP tunnels in Claude Enterprise, the minimum is Helm chart 3.0.0. Anthropic supports that chart version and every later one, and the support extends to the images belonging to those releases. For release 3.0.0 those images are `tunnel-gateway` `v1.0.0` and `tunnel-client` `v0.4.9`.

As for the worry, Anthropic gives notice before raising the minimum. The lead can enter "3.0.0 and later" in the row, then compare it with the chart version that `helm list -n mcp-tunnel` shows for his install made with `helm`.